While testing a GKE deployment, a site reliability engineer named Farid notices that the self-hosted Agent Proxy for Claude Code is acting with the node's service account rather than the narrow one he intended for it.

This can happen when Workload Identity isn't configured. On a Google Cloud VM or in GKE, unless the `GOOGLE_APPLICATION_CREDENTIALS` environment variable is set, the proxy uses one of two identities: the VM's attached service account, or the Kubernetes service account's identity with Workload Identity. It gets either one from the metadata server.

In GKE without Workload Identity, the proxy can use the node's service account. Farid fixes this by setting up Workload Identity for the proxy's Kubernetes service account. If he ran the proxy on a plain Google Cloud VM instead, the attached service account would be the one to restrict.